Support staff at a home-security camera maker complain that tickets keep moving. Some are handed sideways to another team, and others are pushed up to senior engineers. The developer of the Claude-based router logs both as "moved" and can't say whether the count is high.

Two separate success criteria cover these moves. Rerouting rate is how often tickets need reassigning after the initial routing. The aim is below 10 percent, and top-performing systems reach 5 percent or less. Escalation rate is how often tickets must go to a higher tier of support. The target there is below 20 percent, with best-in-class systems at 10 percent or less.

A lower rerouting rate suggests more accurate initial routing, and a lower escalation rate often indicates the same. Splitting the "moved" log into reassignments and escalations lets the developer check each against its own threshold.